**Decision guide: do you need matter workspaces in employment-legal?**

The matter-workspace skill belongs to the `employment-legal` plugin in Anthropic's claude-for-legal repository. It creates, lists, switches, closes and detaches workspaces, each of which keeps one client engagement's context from leaking into another. Whether it is useful depends on how you practice.

**If you are in-house with one client:** you do not need it. Workspaces are off by default, and in-house users work from practice-level context only. When `Enabled` is `✗` under `## Matter workspaces` in the practice-level CLAUDE.md (the plugin's practice profile), the skill does not run. Claude is told not to raise an error, because the disabled state is the expected one for in-house users, and to explain that workspaces are off.

**If you are in private practice with several clients:** the skill was written for you, whether you work solo, in a small firm or in a large firm. Workspaces turn on for private-practice users at cold-start, the plugin's first-run interview.

**If you serve several clients but workspaces are off:** either edit the `## Matter workspaces` section of the practice-level CLAUDE.md, or follow the suggestion that Claude is told to give, which is to re-run the interview and select a private-practice setting:

```
/employment-legal:cold-start-interview --redo
```

The check happens at the start of every invocation. The skill directs Claude first to read `~/.claude/plugins/config/claude-for-legal/employment-legal/CLAUDE.md` and confirm that `## Matter workspaces` is populated. With workspaces enabled, Claude then dispatches on the first token of `$ARGUMENTS`, and it is to show you what changed and confirm before writing.